**Q: What does the cookbook's `ContextualVectorDB` give me beyond a plain loop?**

`ContextualVectorDB` is the Python class in the Claude Cookbook guide "Enhancing RAG with Contextual Retrieval" (September 13, 2024) that has Claude write a short context for each chunk before the chunk is embedded. It has four key features:

- **Parallel processing:** it uses `ThreadPoolExecutor` to contextualize multiple chunks simultaneously, with a configurable thread count.
- **Automatic prompt caching:** it processes chunks document-by-document to maximize cache hits on the full document text.
- **Token tracking:** it monitors cache performance and calculates the cost savings.
- **Persistent storage:** it saves both the embeddings and the contextualized metadata to disk.